The methods he needs don't show up in his editor. A developer at an amateur-astronomy app company has added Anthropic's crate to a Rust utility meant to register the company's Google Cloud bucket, and he starts to consider hand-writing the HTTP calls.

The methods exist but have to be switched on. Registering a bucket for customer-owned storage, which Enterprise Frontier Safeguards (EFS, in beta) uses to keep a workspace's Sealed Safety Data in your own cloud account, is done through the Admin API. In the Anthropic Rust SDK, the Admin API methods sit behind the `admin` feature:

```bash
cargo add anthropic --features admin
```

After that, he sets `ANTHROPIC_AUTH_TOKEN` to an access token with the `org:admin` scope, from an account with the admin role. He also unsets `ANTHROPIC_API_KEY`, since the SDK sends the key when both are set.